Whether a starting CAD model was altered during a run shows in its version number, so that number is read again near the end, without writing, and compared with the value taken at the start. A mismatch stops the run, and the user hears immediately which model changed and what the two version numbers are. The skill does not roll anything back; only the user restores an earlier version, in Fusion. Claude for Manufacturing specifies this as step 7 of `adapt-prior-model.md`.